**Forcing all sandbox egress through one upstream proxy**

A host that wants every permitted request from a workload to pass through an upstream proxy, with no way around it, can get this from Anthropic Sandbox Runtime's standalone proxy. Allowed requests are tunnelled to the upstream with CONNECT once the external decider process has had its header changes and credential applied. If the upstream goes down, nothing is sent directly instead. The `NO_PROXY` variable has no effect, and plain-HTTP requests are turned away. The option that produces this behaviour is the `--parent-proxy` flag of `srt-proxy`.